Two engineers work on a video game's quest-writing pipeline, built in Go on Claude Managed Agents (beta). One pastes in a teammate's snippet that sets `OfBetaManagedAgentsAgent`, and the compiler answers `unknown field`. Both of them use v2 of the Claude Go SDK, the major version for API version `2026-10-21`, so the failure looks puzzling.

The two are on different v2 releases. The latest version of the Go SDK dropped a stray `s` from six field names in beta unions (types holding one of several variants) and from the constructors named after two of them. Older v2 versions keep the `s`, so there the field is `OfBetaManagedAgentsAgents`.

When Go reports one of these names as `undefined` or as an `unknown field`, try the other spelling. The same applies to pairs such as `OfBetaManagedAgentsAdvisors` and `OfBetaManagedAgentsAdvisor`.